**Q: Our reviewer thinks a tight `egress.mode` cuts off every route out, MCP tools included, on self-hosted Claude Managed Agents for Kubernetes. Is that right?**

It isn't. The `egress.mode` setting in `cma-values.yaml` limits only the sandbox's own traffic, meaning what code in the sandbox pod can reach over the network.

Model calls and connections to MCP servers come from your server, not from the sandbox. They therefore work in all three modes: `closed`, `gateway` and `publicInternet`. You can narrow the mode without losing either.

The same design leaves a path open. An agent can still send data out through model calls and MCP servers even when its sandbox is `closed`, so your review should count those as outbound routes that `egress.mode` does not control.